**What exactly does `read_only` enforce on a memory store when the Claude Managed Agents sandbox is self-hosted?**

It guards against upload, not against local modification. In Managed Agents (beta), the worker keeps a local copy of the store under `/mnt/memory/`, and `read_only` blocks three things:

- The worker's `write` and `edit` tools refuse to write under the store's directory.
- The worker uploads nothing from that directory.
- The memory store endpoints reject writes to the store made with the session's `secret` (`Secret` in C# and Go), the per-session credential on the work item.

The local files can still change. Commands the agent runs through the `bash` tool can modify them, and so can custom tools or MCP servers that you serve from the sandbox, since those run with the worker's permissions.